On Page 1 of an equity research initiation report, the first figure is typically either the stock price chart or the revenue growth trajectory, and later figures take their numbers in order of appearance. Captions go directly under each visual, with the source line last, smaller and in italics, at the figure's very bottom. This layout follows the placement guidelines of the Equity Research Initiation Report Template in the initiating-coverage skill, published by Anthropic in anthropics/financial-services.